**Managed Agents: where do domain lists and the content cap for web fetch go?**

They go on the `web_fetch` entry of the agent toolset. On Claude Managed Agents, web fetch is on by default in that toolset, and its entry accepts three settings you may know from the Messages API:

- `allowed_domains`, to fetch only from the listed domains
- `blocked_domains`, to never fetch from the listed domains
- `max_content_tokens`, to truncate fetched text at an approximate token limit

In the Messages API, the same fields sit in the tool definition inside the request's `tools`. Some options don't carry over: web fetch on Managed Agents comes without `max_uses`, `citations` or `cache_control`.